`claude rm` was reworded in Claude Code 2.1.323 to say that a session is removed from the list, not deleted, and the agents view got the same wording. The help text for `claude rm` says that the conversation is kept and that `claude --resume` lists it.

```
claude rm
claude --resume
```